**Troubleshooting: the Medidata connector in Claude Code**

**Symptom:** You want to use the Medidata connector, which links Claude to Medidata clinical trial platform data, from Claude Code, but you don't see it.

**Check 1: Look in the right place.** Run this command in Claude Code:

```
/mcp
```

The connector belongs in the claude.ai section of the list that appears. If Medidata is missing there, go to the end of that section and select "Show unused connectors".

**Check 2: Confirm that Medidata is connected in Claude.** Connecting it in Claude is the first step for Claude Code users. As an individual user, open Settings > Connectors, find "Medidata", click "Connect", and complete the authentication instructions.

**Check 3: Compare accounts.** Claude Code has to be signed in with the same Claude account that you used to connect Medidata. To change accounts, run:

```
/login
```

**Check 4: Restart.** After signing in, restart Claude Code, then run `/mcp` again and look at the claude.ai section.

**Related symptom:** The connector is listed, but you can't use Site Ranking.

Access to the connector's two services follows different rules. Platform Help, which answers questions from Medidata's product documentation, is available to all Medidata platform users. Site Ranking, which predicts during protocol or study planning which sites align with enrollment goals, is offered only to subscribed customers of Medidata's Intelligent Trials/Study Feasibility application. Holding the subscription is one condition, and the other is that your subscription access matches the queries you make. Check both before repeating the Claude Code steps.